**Change a Zoom Room's location**

Change a Zoom Room's location is a Zoom API endpoint with its own granular OAuth scope in the Zoom plugin's scopes reference, `granular-scopes.md`, in Anthropic's knowledge-work-plugins repository. Its resource name is `room_location`, and it comes in `:admin` and `:master` forms:

```text
zoom_rooms:update:room_location:admin
zoom_rooms:update:room_location:master
```

That scope is separate from `zoom_rooms:update:room`, which the same reference assigns to the Update a Zoom Room profile endpoint. Both share the `update` action and differ in the resource part.